**Worked Example: Following an "@" Mention from Keyboard to Model**

The Python CLI application in the Claude Academy course "Introduction to Model Context Protocol" uses the "@" character to pull in MCP resources. A resource is information that a Model Context Protocol (MCP) server exposes for direct use in a prompt. This example traces one question through the application.

1. **The user starts typing.** They enter "What's in the @" and begin a resource name. The CLI shows the available resources in an autocomplete list.
2. **The user picks an entry.** The arrow keys and space are used to select a resource from that list.
3. **The application recognizes the request.** Input in the style of "What's in the @..." is treated by the application code as a resource request, so the code sends a ReadResourceRequest to the MCP server.
4. **The server replies.** A ReadResourceResult comes back to the application, carrying the actual content of the resource.
5. **The prompt is assembled.** The application includes the resource content directly in the user's prompt.
6. **Everything goes to the AI model.** The question and the content are sent together, and no additional tool calls are required.

The MCP messages in steps 3 and 4 pass between the application code and the server before the prompt is sent. By the time the AI model reads the question, the content that the user mentioned is already in front of it. Running this same sequence is how you test resource access once the client's resource reading is implemented.